**`BetaManagedAgentsMCPOAuthAuthResponse`**

`BetaManagedAgentsMCPOAuthAuthResponse` is the shape of `auth` when the Claude API returns a Managed Agents vault credential (beta) of type `mcp_oauth`, meaning OAuth details for an MCP server. It contains `type`, set to `"mcp_oauth"`, and `mcp_server_url`, the URL of the MCP server that the credential authenticates against. Two fields are optional: `expires_at`, the access token's expiry in RFC 3339, which is absent if the expiry isn't known, and `refresh`, the refresh token configuration. The access token is not part of this response.